**Time to production for Pendo once it switched to Claude Managed Agents?**

About three days, according to Zain Lakhani, Pendo's Chief AI Officer, who summed it up as "Three days versus months of trying to build it ourselves." He said Pendo had been asking for the things Claude Managed Agents provides: session management, shared memory and sandboxing. Each of those was a gap Pendo previously had to fill on its own while building Novus, its product that finds and fixes usability issues in customer applications. Claude Managed Agents is Anthropic's suite of composable APIs for building and deploying cloud-hosted agents.